**`claudeMdExcludes`**

`claudeMdExcludes` is a Claude Code setting for skipping CLAUDE.md files, the markdown files that give Claude persistent instructions. It is meant for large monorepos, where Claude Code can pick up CLAUDE.md files that belong to other teams. Since Claude Code concatenates all the files it discovers into context, those other teams' instructions would be included with yours unless this setting skips them.